Before a diff from Claude Code is accepted, have Claude state its assumptions. Once a Skill, slash command or MCP capability is set up, try it on a case where it could fail. With CLAUDE.md, hooks and subagents in place, review that configuration and confirm that Claude's use of it matches what you expect. In Anthropic's curriculum these habits for evaluating Claude's work are the Discernment checks for the Basic, Middle and Lasting levels of Claude Code, in that order.